Darnell was laid off from a print shop last month and already uses Claude to tidy up his cover letters. He is tired of switching between a chat window and a job board, and he wonders whether he can look for openings in the same place where he writes.

The Claude marketplace on claude.com lists a plugin for this called ZipRecruiter. It lets a user search ZipRecruiter jobs and apply without leaving Claude, and it covers remote, part time and full time jobs near the user. The listing describes the results as jobs hiring now on ZipRecruiter. Darnell can open the listing at claude.com/marketplace/plugins/ziprecruiter and choose "Add to Claude". One limit applies: if a job is hosted on a company's own website, he finishes that application on the company's site.